# Decision guide: choosing a credential that outlives a turn in Claude Desktop SSH remote sessions

Use this guide when a turn in an SSH remote session must finish while the device is asleep or Claude Desktop is closed. The Claude Code engine on the host then needs a credential that lasts longer than the turn, meaning Claude's work until it finishes responding.

**Accept the cost first.** All three options run counter to the advice to prefer short-lived tokens. The credential sits on each host that `sshHostAllowlist` admits and where a user has started a session, and a copy taken from a host keeps working after the engine ends, until expiry or revocation at your provider or gateway. A turn can still stop at a permission prompt.

| Your setup | Option | Watch for |
| - | - | - |
| Credential helper | Issue a longer-lived token, if the provider or gateway allows it | Cover the longest turn plus at least `inferenceCredentialHelperTtlSec` |
| Provider supports a static credential on a remote host | Static API key or bearer token | One key serves everyone with the same configuration, and revoking it cuts off model requests for all of them |
| Single sign-on or another in-app sign-in | Longer token lifetime | Only the issuing identity provider or cloud provider can lengthen it |

Between the first two, prefer the helper's token, because it still expires, while a static key works until the provider or gateway stops accepting it. `inferenceCredentialHelperTtlSec` controls how long Claude Desktop caches the helper's output on the device and doesn't set the token's validity.

For Workforce Identity sign-in, the lifetime is the workforce pool's session duration in Google Cloud, 1 hour by default. With an in-app sign-in, Claude Desktop gets a new token when the old one is about to expire or has been refused, so a turn can still start on a nearly expired token. A longer lifetime only makes that less likely.